**"You should know" in Claude Code**

"You should know" is a Claude Code feature that looks for one thing you ought to know but might have missed, such as a tradeoff Claude chose without calling it out or a result that may be off. When it finds one, a short note appears above the prompt input:

```text
  Heads up · There was a change to how folder sharing starts in June, which may have bumped usage metrics artificially.
  1: Learn more   2: Knew this already   0: Dismiss
```

It is off by default and requires Claude Code v2.1.287 or later.